A beekeeping cooperative lets a Claude Managed Agents assistant keep hive-inspection notes between sessions. The developer plans a separate history table, filled by hand after every change, so that a bad edit can be traced and undone.

That table is unnecessary when the notes live in a memory store, a workspace-scoped collection of small text documents (memories) that persists across sessions. Each create, update or delete of a memory produces a memory version: an immutable snapshot whose ID starts with `memver_`. The snapshots form an audit trail and allow rollback to an earlier state. In Python:

```python
for v in client.beta.memory_stores.memory_versions.list(store.id, memory_id=mem.id):
    print(f"{v.id}: {v.operation}")
```

Memory stores are in public beta under the `agent-memory-2026-07-22` header, which the SDK sets automatically on `client.beta.memory_stores.*` calls.